A chief of staff wants one slide per month: how many meetings, how many minutes, how many people, the typical length and the busiest day. The Zoom plugin's usage-reporting guide, in Anthropic's knowledge-work-plugins repository, derives all five from Zoom's daily report, held here in `daily`:

```javascript
return {
  totalMeetings: daily.dates.reduce((sum, d) => sum + d.meetings, 0),
  totalMinutes: daily.dates.reduce((sum, d) => sum + d.meeting_minutes, 0),
  totalParticipants: daily.dates.reduce((sum, d) => sum + d.participants, 0),
  averageMeetingDuration: daily.dates.length > 0 
    ? daily.total_meeting_minutes / daily.total_meetings 
    : 0,
  peakDay: daily.dates.reduce((max, d) => 
    d.meetings > max.meetings ? d : max, { meetings: 0 }
  )
};
```

The three totals add up `meetings`, `meeting_minutes` and `participants` across the `dates` entries. The average divides `total_meeting_minutes` by `total_meetings` and falls back to 0 when the report has no dates. The peak day is the entry with the highest meeting count.